"Who is responsible" is the accountability element of an AI diligence statement, the written acknowledgment of how Claude or another AI tool contributed to a piece of work. In it, the author affirms that they stand behind the final output. That affirmation is what turns a disclosure of AI use into a commitment.